Approximately $5.0 billion invested by Uber, and $3.8 billion of marketable securities plus $0.5 billion of term deposits bought by Lyft: these 2021 figures appear in sub-answers that draw on text retrieved from the two companies' 10-K filings. Openings like "Based on the context provided" tie each answer to that retrieved material. The answers were logged for an investments comparison run through `SubQuestionQueryEngine`, LlamaIndex's engine for decomposing a question across documents. The Python example is a Claude Cookbook notebook published March 1, 2024, whose LLM is set to Claude Opus 5.5.